**Extending validation without touching the worker**

A new way of validating extracted values can be introduced with one added branch in the validation pass, leaving both `rules.md` and the extraction worker's contract exactly as they were. This is how Anthropic's clinical-note-extract skill, in anthropics/healthcare, handles the `kind` field of a schema's `check` object. Five kinds exist today, named `terminology`, `range`, `date`, `pattern` and `enum`. One of them appears in the skill's example schema as follows:

```json
"check": {"kind": "range", "min": 5, "max": 150, "unit": "%"}
```